The night before a demo, a QA tester opens the browser console on a video app built with the Zoom Video SDK for Web and sees red errors about blocked requests. Video and audio seem fine, but she wonders whether to hold the release. The messages look like this:

```
Access to fetch at 'https://log-external-gateway.zoom.us/...' has been blocked by CORS policy
```

According to the Zoom plugin's Video SDK for Web reference, CORS errors to `log-external-gateway.zoom.us` are harmless and can be safely ignored. The blocked requests are telemetry, and what blocks them is the COOP/COEP headers, meaning `Cross-Origin-Opener-Policy` and `Cross-Origin-Embedder-Policy`. The reference states that these errors don't affect SDK functionality. Its advice covers errors to that address, so the tester should check that the URL in each message matches before dismissing it.